**Telling Claude what a Java tool and its fields mean**

Suppose a weather tool should be described as fetching current conditions, and its `location` parameter as a city and state. With the Claude Java SDK's beta tool runner, which runs tools for you, both texts are annotations on the input class. The one above the class is `@JsonClassDescription`, and the one above every public field is `@JsonPropertyDescription`.

```java
@JsonClassDescription("Get the current weather in a given location")
static class GetWeather {
    @JsonPropertyDescription("The city and state, e.g. San Francisco, CA")
    public String location;
}
```